The catalog refresh in the `seo-ai-visibility` skill (Anthropic's Small Business plugin) decides which products get fixed first with the rule "Order by revenue, not by score." Claude is told to sort the catalog by units sold or by revenue over the last 90 days, begin at the top of that list, and tell the owner that this is the ordering it is using. The reasoning given is that fixing a product that sells one unit a year wastes the owner's approval attention.